**We told Claude in Slack to remember our team's conventions. I assumed memory is the strongest thing a member can set. Is there anything above it?**

There is. Each channel's Claude Tag Configure page on claude.ai has a **Channel instructions** field for standing guidance, and what you write there outranks channel memory. Channel memory is the set of facts Claude saves while working in the channel, such as a request to post reports as a table.

Conventions that should take priority belong in **Channel instructions**. Open the page from the **Configure** link in the footer of any Claude reply in the channel. Channel members who belong to your Claude organization can edit it, unless an admin has restricted editing to admins.